Both very high and negative margins draw a label in a three-statement model. On the high side, Gross Margin over 80% brings "WARNING: Verify revenue/COGS" and EBITDA Margin over 50% brings "WARNING: Unusually high". On the negative side, Gross Margin under 0% produces "ERROR: Review COGS" and EBITDA Margin under 0% produces "FLAG: Operating losses". COGS here stands for cost of goods sold. These tests are among the Margin Reasonability Flags of the 3-statement-model skill in Anthropic's GitHub repository anthropics/financial-services.